**How the SDK files and config.txt reach bin/ in a Linux Zoom meeting app**

To fill the `bin/` directory, the build uses `file(COPY ...)` to bring over the contents of `lib/zoom_meeting_sdk/` and `configure_file(... COPYONLY)` to place `config.txt` there. Ahead of both copies, an `execute_process` call runs `ln -sf libmeetingsdk.so libmeetingsdk.so.1` with `lib/zoom_meeting_sdk` as its working directory, giving the SDK library a second name. These steps close the CMakeLists.txt template for the Zoom Meeting SDK on Linux in the partner-built Zoom plugin, part of anthropics/knowledge-work-plugins.